**Is prompt caching simply unsupported on `bedrock-runtime`?**

*A teammate told me Claude can't cache there at all, because his test came back with a 400.*

Your teammate most likely hit a narrower limit. Amazon Bedrock (`bedrock-runtime`) supports Claude prompt caching, but it rejects automatic caching, the mode enabled by a `cache_control` field at the top level of the request. That field triggers a 400 error there. Remove it and use explicit cache breakpoints, meaning `cache_control` attached to a content block:

```json
"system": [
  {
    "type": "text",
    "text": "You are a helpful assistant.",
    "cache_control": { "type": "ephemeral" }
  }
]
```

`bedrock-runtime` is the only platform with this exception. Automatic caching works on every other platform, so the top-level field can stay in your requests elsewhere.